# Worked example: what `skills` and `memory` put into a Claude Code subagent at launch

A team keeps this Claude Code subagent in its repository, with auto memory turned on:

```yaml
---
name: api-developer
description: Implement API endpoints following team conventions
skills:
  - api-conventions
  - error-handling-patterns
memory: project
---

Implement API endpoints. Follow the conventions and patterns from the preloaded skills.
```

**Skills.** When the subagent starts, the complete text of `api-conventions` and `error-handling-patterns` is injected into its context, so it doesn't have to look them up mid-task. Two names are well within the cap. Had the team listed 40 different skills, only the first 32 distinct names would load.

**Memory location.** Because the scope is `project`, the directory is `.claude/agent-memory/api-developer/`, and the team can share it through version control. Switching to `local` would move it to `.claude/agent-memory-local/api-developer/`, which suits project knowledge that shouldn't be checked in. Choosing `user` would place a folder named after the subagent in `~/.claude/agent-memory/`, for learnings that span all projects.

**Memory content.** Suppose `MEMORY.md` in that directory has reached 260 short lines and is still under 25KB. The system prompt includes the first 200 lines, since that limit comes first. A file with very long lines could hit 25KB earlier and be cut there. The prompt also explains how to read and write the directory and tells the subagent to curate `MEMORY.md` once it exceeds the limit.

**Conversation history.** None of it comes along. The same holds for the inverse setup, `context: fork` in a skill, which injects the skill content into an agent you specify. In the file above, by contrast, the subagent controls the system prompt and loads the skills.